Zero hallucinations was the result of a multi-week validation of Claude's output on live marketing data, carried out at one agency before clients were given the Supermetrics integration with Claude. Anthropic's case study on Supermetrics reports the result without naming the Claude model that was checked. The agency was Layer, and the person who did the checking was its digital marketing strategist Morten Kleven, who said he had "not found a single hallucination or incorrect data point."